**Q: We left "Allow sign-in from the Claude add-in" off, so nobody can log in to the Office add-in with their own Claude subscription. Correct?**

Not correct. In the Claude for Microsoft 365 add-in, a member who selects "Log in" can sign in with another paid Claude account or organization. That holds whether sign-in is on or off in the Enterprise Admin Console.

Take a personal plan as the example. The add-in then sends prompts and document content to Anthropic, and your console settings don't apply. To block personal plans and organizations that you don't allow, set up tenant restrictions and include your organization's ID in the allowed list. They need a proxy with TLS inspection and cover only the traffic through that proxy.